**Inbox socket access control in Claude Code**

A Claude Code session's inbox socket, where cross-session messages from the same machine arrive, is closed to other operating-system users. On macOS and Linux, Claude Code restricts the socket to your own user. Native Windows takes another approach: each connection has to authenticate first, using a key that only your operating-system user can read. With either mechanism, sessions belonging to someone else on a shared machine can't deliver messages to yours.